**What credentials should I have ready before rotating an MCP tunnel token programmatically? And is there anything to clean up after?**

Three values are always needed: the federation rule ID, your organization ID, and an OIDC JWT.

```bash
export ANTHROPIC_FEDERATION_RULE_ID=fdrl_...
export ANTHROPIC_ORGANIZATION_ID=00000000-0000-0000-0000-000000000000
export ANTHROPIC_IDENTITY_TOKEN=...
```

Mint the JWT anew, since the one from install will have expired. Add `TUNNEL_ID` only if you set it during install, and `ANTHROPIC_WORKSPACE_ID` if your rule is workspace-scoped.

As for cleanup, no API token exists to revoke, because the setup component authenticates with Workload Identity Federation. This covers MCP tunnels on Claude Platform (research preview) deployed with Docker Compose and programmatic access, where the rotation itself is triggered by incrementing `--token-version` in `docker-compose.yaml`.